# Decision guide: should this above-level ELA extension ship?

An extension is the added work given to above-level students when Anthropic's `k12-lesson-differentiation` skill tiers a lesson. Rules R6 and R7 of the skill's English language arts (ELA) reference decide whether a candidate is kept.

**Does it leave the shared core intact?** Under R6, tiers keep the same text, prompt and core task where pedagogically possible. The text, the writing purpose or prompt, the structural challenge the standard targets, and the topic or context should not change. The depth of the extension or reflection prompt may differ, along with embedded scaffolds and optional teacher supports during conferring.

**Can the new thinking be named?** R7 asks: "what new thinking does this require that the at-level student isn't already doing?" With no answer, the extension is cosmetic and should not ship.

**Does it require at least one of six types?**

- *Author's craft analysis* moves from what the text says to why the author made a choice and what effect it creates.
- *Perspective shift* retells from another character's or narrator's point of view, argues the opposing claim, or rewrites from a different rhetorical purpose.
- *Cross-text synthesis* connects to a second text and compares argument, structure, author perspective or theme.
- *Structural insight* generalizes about genre, structure or author strategy that the at-level task treats as a single instance.
- *Open generative task* has the student produce something new, such as a counterargument.
- *Forward-standard preview* brings in a real conceptual element from a higher-grade ELA standard, not just its vocabulary.

**Is it a reject case?** More of the same, a notation or vocabulary swap only, and a restatement are all rejected.

**How many survive?** If only one meaningful extension fits, only that one is included.